The owner of a small machine shop opens his new morning page on day one, looks for history charts and finds only a sentence.

This is expected in the morning-plant-pulse skill of Anthropic's Claude for Manufacturing plugin. When no history is stored and there is nothing to back-fill, the Trend panel holds no empty chart and says *"First run: no stored history yet. The trend starts with tomorrow's run."*

A fallback run is a different case, because there the trend cannot read stored records. If the exports themselves cover earlier days, the panel may be built from them during that run and labelled *"from this run's exports, not stored history"*. If they don't, the panel says that the trend is unavailable because the dashboard could not be read.